Before writing any code, a data scientist at an agricultural supplier needs to tell his manager which models the team could choose from if it reaches Claude through AWS. His manager adds a follow-up question: what happens when a newer model comes out?

At its general availability on May 11, 2026, the Claude Platform on AWS offered three models: Claude Opus 4.7, Sonnet 4.6 and Haiku 4.5. The Claude Platform on AWS is Anthropic's way for AWS customers to use the full set of Claude Platform features with AWS authentication and billing. On the follow-up, Anthropic said that new models would ship on the Claude Platform on AWS as they launch. The three names describe the lineup on that date, and the data scientist can report Anthropic's statement that later models join as they are released.